**When search, bulk reads and typed errors entered MCP's filesystem scope**

Search, bulk reads and typed errors joined the resource scope of the Model Context Protocol (MCP) group working on filesystem-shaped resources on 2026-10-27. An earlier revision, made on 2026-09-10, had widened the group's scope to filesystem semantics. Both changes amended a document first issued on 2026-08-24, the initial charter of the MCP Filesystems Working Group.